The skill-creator skill's workflow patterns reference, in Anthropic's anthropics/financial-services repository, illustrates a sequential workflow (a task broken into ordered steps) with an overview of filling a PDF form, written for a skill's SKILL.md file:

```markdown
Filling a PDF form involves these steps:

1. Analyze the form (run analyze_form.py)
2. Create field mapping (edit fields.json)
3. Validate mapping (run validate_fields.py)
4. Fill the form (run fill_form.py)
5. Verify output (run verify_output.py)
```

Every one of the five numbered steps names, in parentheses, the script to run or the file to edit.